# Mentoring conversation: adding a checkpoint to an Agent Skill

*Two developers discuss an Agent Skill, a bundle of instructions and scripts for Claude, that rewrites a large batch of records in place.*

**Priya:** My Skill overwrites the records directly. Is that risky?

**Tom:** It is both a batch operation and a destructive change. Those are two of the four situations that call for plan-validate-execute. The others are complex validation rules and high-stakes operations.

**Priya:** What does the pattern add?

**Tom:** A verifiable intermediate output. Claude writes its plan in a structured format, and a script checks the plan before anything is executed. The stages are analyze, create plan file, validate plan, execute, verify.

**Priya:** Claude could look over its own plan. Why involve a script?

**Tom:** A script gives objective verification that a machine can perform. It also runs before the changes land, so errors are caught early.

**Priya:** And when validation fails?

**Tom:** Claude revises the plan and tries again. Planning is reversible because your originals have not been touched, and the error messages point at specific problems, which keeps debugging clear.

**Priya:** I could tell Claude to generate the validator on each run and skip writing one.

**Tom:** Validation is deterministic work, so bundle a script instead. For a form, that means writing something like `validate_form.py` yourself rather than asking Claude to produce validation code. A pre-made script is more reliable than generated code and stays consistent from one use to the next.

**Priya:** Then I need a plan file, a validator, and a verify step at the end.

**Tom:** Yes, with execution placed after the validation stage.